**Is an Enterprise plan required to list a connector?**

*A colleague told me only Enterprise customers can submit an MCP server to the Claude Connectors Directory. I'm a developer on my company's Team plan, not an Owner. Am I locked out?*

Enterprise isn't required. Anyone on a paid Claude plan can submit an MCP server to the Connectors Directory, Claude's catalog of verified and community connectors. Your role does matter, though: on Team and Enterprise plans, an Owner submits. As a non-Owner on a Team plan, ask one of your organization's Owners to submit the server through the developer portal at claude.ai/directory/manage. Role and organization requirements apply to submitters, so check the "who can submit to the directory" requirements first.